A tester named Tomasz is writing cases for broken data. He has one sample that simply stops halfway, and others that are wrong in different ways: a stray word, a loose backslash, a square bracket closing a curly brace. He wonders which of these the partial JSON parser vendored in the Anthropic SDK for TypeScript will try to fix.

The parser does not repair text that is not truncated JSON, where truncated means cut off before its end. Two kinds of input fall outside repair. The first is an unknown word or character outside a string, and a backslash counts as such a character. The second is a closing bracket that does not match the innermost open one:

```
{"a": [1, 2}
```

Here `}` arrives while `[` is the innermost open bracket. Tomasz marks this sample, the stray word and the loose backslash as cases that are left unrepaired.